**Being asked to sign in to Microsoft 365 again**

Amara, an executive assistant, opens Claude Desktop after an update and finds that the Microsoft 365 connector wants her to sign in, though she connected it weeks ago. She only has to sign in once more.

For `managedMcpServers` entries with `server: "microsoft365"`, Claude Desktop v4.29.0 (2026-10-27) began keeping each user's saved sign-in per combination of four settings: `tenantId`, `clientId`, `azureCloud` and `continuousAccessEvaluation`. Users who had already connected had to sign in again once after this update.

Her administrator should note the lasting effect. A change to any of those four settings starts users from a fresh sign-in. If he later points the entry at a different `clientId`, for example, staff will be asked to sign in again.